`company-profile.md` is a company profile shared by the plugins in Anthropic's claude-for-legal repository, stored at `~/.claude/plugins/config/claude-for-legal/company-profile.md`. The privacy-legal cold-start interview looks for it. If the file exists, Claude reads it and shows a one-line confirmation, and the user can say "update" to change it. Once it is confirmed, the company questions are skipped. If the file does not exist, the interview asks those questions and writes the profile from the template at `references/company-profile-template.md`, so the other legal plugins can skip them.